To find out which scheduled triggers of a Claude Managed Agents (beta) deployment failed and why, request only the runs with errors and print each one's timestamp, error type and message. In Python:

```python
for run in client.beta.deployment_runs.list(
    deployment_id=deployment.id,
    has_error=True,
):
    print(run.created_at, run.error.type, run.error.message)
```

Without the `has_error=True` filter, the loop covers the deployment's full run history, and `print(run.created_at, run.session_id or run.error.type)` handles successes and failures in one line. Either view comes from the same method, `client.beta.deployment_runs.list`.